**Deleting a target from a Claude Tag bundle**

*We added a target to one of our Claude Tag bundles by mistake. How do I take it off again from my TypeScript code, and what should I expect back?*

Use the Anthropic TypeScript SDK's beta method `client.beta.organization.claudeTag.bundles.targets.delete`. Its first argument is the ID of the target, not of the bundle, and a params object follows. Here `client` is the SDK client, `targetID` is the target to remove, and `params` holds the request parameters:

```ts
const deleted = await client.beta.organization.claudeTag.bundles.targets.delete(
  targetID,
  { ...params },
);
```

This sends DELETE /v1/organizations/claude_tag/bundles/{bundle_id}/targets/{target_id}. Expect a `BetaClaudeTagDeletedBundleTarget` in return, which is a different type from the `BetaClaudeTagBundleTarget` that `create` and `retrieve` give you.